Prompt tuning for verbosity on Claude Opus 4.8 might be needed when a product depends on a particular output style or length. To make the model write less, add an instruction like this one:

```text
Provide concise, focused responses. Skip non-essential context, and keep examples minimal.
```

A recurring kind of verbosity, such as over-explaining, can be targeted with further instructions. Positive examples of the right level of concision tend to work better than negative examples or a list of things the model should not do.